`GET /v1/organizations/rate_limits` is the List Organization Rate Limits endpoint, part of the beta organization endpoints of the Claude API. Calling it returns the Messages API rate limits that apply to your organization. The result is a list of entries, each describing one rate-limit group and the limiter values configured for it. All of its query parameters are optional, so a plain GET on the path, with no filters, lists every entry.

```bash
curl https://api.anthropic.com/v1/organizations/rate_limits \
    -H 'anthropic-version: 2026-10-21' \
    -H "Authorization: Bearer $ANTHROPIC_API_KEY"
```